# Service accounts in the Claude API

A service account in the Claude API is a named non-human identity within the caller's organization. The account represents something other than a person, and it has a name by which it can be recognized. A sample account named `ci-deploy-bot` illustrates the idea.

Anthropic defines the service account narrowly. It is a pure identity, made up of a name and an organization. Authorization is not kept on the account itself. It lives on whatever references the account, and the things that reference it are federation rules. An administrator who wants to know who an identity is looks at the service account, while a question about authorization leads to the federation rules that point at it.

One account can be read with Get Service Account, one of the Claude API's beta organization endpoints:

```
GET /v1/organizations/service_accounts/{service_account_id}
```

The call looks up a single service account by its ID, and the result comes back as a `BetaServiceAccount` object. Calling it takes an OAuth access token with the `org:admin` scope, because Admin API keys are not accepted there.

Three values from the sample 200 response show what a returned account can look like:

| Field | Sample value |
|---|---|
| `type` | `"service_account"` |
| `name` | `"ci-deploy-bot"` |
| `organization_role` | `"admin"` |

These values belong to one illustrative account. The `name` value is the name half of the name-plus-organization definition, and `type` labels the object as a service account.